**Why handoff contracts are separate artifacts**

A handoff contract in the Claude for Manufacturing plugin defines the data shape passed from a producing skill to a consuming skill, and it belongs to neither of them. It is kept as its own file, apart from both skills. The plugin's contracts README explains the choice: a contract owned by its producer "drifts toward whatever the producer found convenient", and the consumer finds out about that drift in production.